**Organizations that can't pay for their own Claude API requests**

Some organizations using Claude Platform linked billing (beta) are limited by Anthropic to billing customers. For them, the usual fallback of covering a request with `bill_to: "self"` is unavailable, and the customer has to be the payer. There are two ways to arrange that: authenticate with the customer's access token, or put `bill_to: "user_profile"` in `billing_policy`, which requires the beta header `user-profiles-billing-2026-10-01`. A request that does neither is refused with `403 linked_billing_required`, and that omission is the first thing to look for when the code appears.